**When an MCP server may ask the client for sampling, input or roots**

While a Model Context Protocol (MCP) server is handling a client's `tools/call`, `resources/read` or `prompts/get`, it can ask the client for LLM help with `sampling/createMessage`, for user input with `elicitation/create`, or for shared storage locations with `roots/list`. Each of those requests must be tied to a request that the client sent first. This requirement comes from SEP-2260 (2026-02-16, Final), a historical record that does not reflect protocol changes made after it was finalized.